**Q: I've got an open-ended macro question and no idea which FXMacroData tool fits it. Is there a command in the Claude plugin that takes the question and sends it to the right place?**

The `/macro-research` slash command in the FXMacroData plugin for Claude is the one to try. It routes a macro research question through available FXMacroData tools, and it does so with provenance, meaning a record of where the information came from. The Claude marketplace listing gives its purpose as "Route a macro research question through available FXMacroData tools with provenance". It should not be confused with the similarly named `/macro-brief`, which builds a sourced macro brief from available releases and indicator history.